The re-run step in `/math-proof:siege`, a math-proof plugin skill for Claude Code, follows a wave (a batch of workers launched together) in which some query was not answered. Each such query gets one fresh worker, once, and all of them are launched in one message; answered queries get nothing. If a query is "partial", meaning its worker was cut off, the new worker's prompt carries an extra paragraph, called `{EARLIER}`, that hands over the unfinished file. When the new workers have returned, the bookkeeping script's `answers` command is run again on all the wave's stems.